Claude Cowork runs on desktop, web, and mobile, but two features are desktop-only. Live artifacts created before August 19, 2026 work through the Claude Desktop app only. So do plugins that include local MCP servers. A plugin is a package that bundles skills, connectors, and sub-agents to customize how Claude works. Claude Desktop offers Cowork on all paid plans for macOS, Windows, and Linux (beta).